Two colleagues at a logistics firm want the same Zoom development guidance. Mei works in Claude Code, while Jonas uses an agent from a different ecosystem, and he doubts that a Claude plugin has anything for him.

The usage notes in the Zoom Plugin's `AGENTS.md` give each of them a path. For Claude Code, the instruction is to install or load the directory as a plugin, so Mei does that with `partner-built/zoom-plugin` from the anthropics/knowledge-work-plugins repository; its manifest is `.claude-plugin/plugin.json`. For other agent ecosystems, the instruction is to treat the `skills/` tree as the primary reusable asset. Jonas therefore works from `skills/`, the folder that holds all of the Zoom Plugin's skills and supporting references, including entry files such as `skills/start/SKILL.md`.